A small travel startup removed its itinerary plugin from Anthropic's directory during a quiet season. Now the founder, Lena, wants it back and has penciled in an announcement for tomorrow morning, assuming she can flip the listing on beforehand.

The control she needs is **Relist plugin**, which brings back a delisted plugin. She opens the plugin from **Submissions** in the developer portal at claude.ai/directory/manage and selects **Relist plugin** on its page.

The timing is the weak part of her plan, because relisting is a request and not an instant switch. The directory may apply it directly, or it may send it to a reviewer, and the request can be declined. Lena should make the request first and hold the announcement until the plugin is listed again.